**A mentoring conversation about Claude clients for cloud platforms in TypeScript**

*Tomás:* I searched for the Google Cloud client in the Anthropic TypeScript SDK family and found two. Is one an alias of the other?

*Ingrid:* No, they're separate. Ask who manages the offering. For Claude Models on Google Cloud (Google managed), install `@anthropic-ai/vertex-sdk` and use `AnthropicVertex`. For Claude Models on Google Cloud (Anthropic managed), install `@anthropic-ai/google-cloud-sdk` and use `AnthropicGoogleCloud`. That second client is in beta.

*Tomás:* How does `AnthropicGoogleCloud` learn my workspace ID?

*Ingrid:* Either pass `workspaceId` to its constructor or set `ANTHROPIC_GOOGLE_CLOUD_WORKSPACE_ID` in the environment. `AnthropicAws`, the beta client for Claude Platform on AWS, offers the same two routes, except that its variable is `ANTHROPIC_AWS_WORKSPACE_ID`.

*Tomás:* Amazon Bedrock confused me differently. It has one package, `@anthropic-ai/bedrock-sdk`, but two clients.

*Ingrid:* There the endpoint decides. If you're calling `bedrock-mantle`, construct `AnthropicBedrockMantle`. If you're using the `InvokeModel` API on `bedrock-runtime`, construct `AnthropicBedrock`.

*Tomás:* So for Google I choose between packages, and for Bedrock I choose between classes inside a package. What about Microsoft Foundry?

*Ingrid:* You use the `AnthropicFoundry` client, and this command installs it:

```bash
npm install @anthropic-ai/foundry-sdk
```

*Tomás:* Then my questions for any new project are the platform, the manager on Google Cloud and the endpoint on Bedrock.

*Ingrid:* Add one more: whether the client you land on is one of the two in beta, `AnthropicGoogleCloud` or `AnthropicAws`.